An AI agent is software that can interact with its environment and perform actions in order to complete a defined goal. At its core, an agent works by having a large language model operate in a loop in real time. Claude Code, Anthropic's agentic coding tool, is an example: it reads a codebase, edits files, and runs commands to reach the goal it has been given.